Lena, a system administrator at a nonprofit, has exactly one Claude project to remove and no wish to write a program for it. She has a terminal open, the project's ID, and her organization's compliance API key.

One curl command to the Delete project endpoint of Anthropic's Compliance API does the job:

```bash
curl https://api.anthropic.com/v1/compliance/apps/projects/$PROJECT_ID \
    -X DELETE \
    -H 'anthropic-version: 2026-10-21' \
    -H "Authorization: Bearer $ANTHROPIC_COMPLIANCE_API_KEY"
```

She sets `PROJECT_ID` to the ID that the list endpoint returns, such as `claude_proj_abc123`, and stores the key in `ANTHROPIC_COMPLIANCE_API_KEY`. The key travels as a Bearer token in the `Authorization` header, `-X DELETE` sets the method, and `anthropic-version` is `2026-10-21`.

Lena checks two things first. The command hard-deletes the project with its documents, files, role assignments and sync sources, and it returns 409 if the project has attached chats.